# A conversation about mirroring Compliance API content

*Two engineers are planning storage for an integration with the Claude Compliance API, whose content endpoints serve Claude Enterprise data.*

**Priya:** My draft copies everything into our own storage. Is that overkill?

**Tomás:** Usually, yes. A copy is justified only where data has to outlive its retention period or its deletion. Otherwise, retrieve it from the API on demand and skip the parallel store.

**Priya:** Start with chats, files and projects.

**Tomás:** Those follow the organization's claude.ai retention policy, unless a user deletes them earlier. Compare the policy with the eDiscovery horizon. If the policy is shorter, export chat and file content before the window runs out, because the API can't hand back what retention already removed.

**Priya:** And remote sessions, the ones that run in the cloud?

**Tomás:** Leaving Claude Tag aside, they have no default period. Users control them by default, and the organization's policy also covers sessions that Claude starts from a chat. If chats or those transcripts must be kept after deletion, under a legal hold for example, archive chat, file, artifact and remote session content while ingesting it.

**Priya:** Why set Claude Tag apart?

**Tomás:** Its transcripts also lack a default period, but they are tied to Slack. Removing a channel, deleting it in Slack, or disconnecting the workspace deletes them, and the API cannot return them afterward. Export at ingestion if they must be retained.

**Priya:** Are there other triggers for archiving?

**Tomás:** Three: a horizon past 6 years for activity metadata or local transcripts, a finite custom retention period that is too short, and a planned hard-delete.